A two-person competitive-intelligence firm uses its most capable model for everything, including reading long web pages. The founder suspects that the reading drives the bill, but she cannot see which part of the work costs what, and she fears that adding helpers could multiply spending.

The Claude Cookbook recipe "Orchestrator pattern: big models for planning, small models for execution" (July 2026) fits. Using the multiagent config in Claude Managed Agents, a frontier orchestrator plans and synthesizes while cheap search workers do the token-heavy web reading in parallel threads. Per-thread `usage.list_cost` meters spend and attributes it to each thread. A session budget acts as the guardrail on fan-out, the spread of work across workers. The recipe compares this two-model team against a rigor-matched solo-frontier control with real bills.